Take a support agent on the Claude API whose eval contains only tickets that ought to be escalated. A version that escalates everything passes every case, and tuning against that suite pushes behavior in a single direction. The set also needs tickets where escalating is the wrong move. The same pairing is needed for refusals, for tool use and for search, where cases that call for searching must be matched by cases that do not. Claude Platform's eval health checklist names this requirement both-directions coverage.